**`provider` and `region`: the smallest Amazon Bedrock setup**

`provider` and `region` are the two keys in a minimal Amazon Bedrock configuration for a self-hosted Claude Managed Agents server:

```yaml
inference:
  provider: bedrock
  region: us-east-1
```

The block holds no credential. For signing, the server takes whatever the AWS SDK's default credential chain finds on the host. A task role or a pod identity can fill that part, and on a workstation `AWS_PROFILE` or `AWS_ACCESS_KEY_ID` can.